After a board meeting ran long, the director of a small nonprofit is left with three problems: last year's annual review deck is in the wrong order, one budget slide is cluttered, and her plan for the spring campaign exists only as a rough bulleted outline.

The Zoho Show plugin for Claude addresses each of them, according to its Claude marketplace listing. The listing says the plugin can "Restructure existing decks, refine individual slides, and turn rough outlines into polished, shareable presentations." The annual review matches the first ability, the budget slide the second, and the campaign outline the third.

She would add Zoho Show from claude.com/marketplace/plugins/zoho-show and describe each change in the chat, since the listing says the work happens without leaving it.